A custom connector is one that a user adds to Claude by URL, and its embedded sites depend on the user's approval. Where embedded sites are available (a limited set of organizations, and not every conversation), Claude lists the origins that the developer declared for the MCP App view and asks the user to allow them. A website loads in the view's `<iframe>` only after the user allows its origin in a conversation.